**Q: I read somewhere that Claude Code's 30-day cleanup can wipe the notes Claude keeps about my project. Is that still a risk?**

That describes older behavior. Auto memory, the notes Claude writes to itself across sessions, lives in `~/.claude/projects/<project>/memory/`. The cleanup sweep that enforces `cleanupPeriodDays` (30 days by default) doesn't delete the memory files there. Claude Code removes the directory itself only if it has been empty for the whole retention period.

What you read likely refers to versions before v2.1.228. In those, the sweep treated folders inside the memory directory as session data and could delete old files beneath it. On v2.1.228 or later, that no longer applies.